An IT support technician gets a ticket from a developer whose laptop has not been updated in a while. The developer wants to use the add-ons from Anthropic's playground repository and asks whether her installed copy of Claude Code is new enough and whether a setting must be switched on first.

The number to check is 2.1.287. The mods in the anthropics/claude-code-playground repository (`blast-radius`, `replay-theater` and `token-weather`) need Claude Code 2.1.287 or later. Mods are plugins with a hooks module that can change what Claude Code does and draw their own UI, and from that version on, mods load by default. The technician compares the laptop's version with 2.1.287. If it is older, Claude Code has to be updated before these mods can be used. If it is 2.1.287 or newer, the version requirement is met.